An engineer at a publishing house is writing a review console with two screens: a table of staff conversations with Claude that ran in the cloud, and a reading pane that shows one conversation in full. His first call fills the table, but he finds no message text in it.

That is expected. For Claude Enterprise organizations, the Compliance API exposes remote sessions, such as Cowork sessions started on claude.ai web or mobile, through two separate endpoints:

```
GET /v1/compliance/apps/sessions/remote
GET /v1/compliance/apps/sessions/remote/{session_id}/messages
```

The first lists session metadata, which suits the table. The second returns the transcript of one session, meaning its user prompts, assistant responses, and tool calls and results. When a reviewer clicks a row, the console takes that row's `id`, puts it in the `{session_id}` position, and calls the second endpoint.